**Q: I've had a ZipRecruiter profile for years, with my resume and contact details on it. I assume Claude can just use those when I apply through the ZipRecruiter plugin, so I won't be retyping everything?**

That's right. According to the plugin's listing in the Claude marketplace, Claude can use the resume and contact info already on your ZipRecruiter profile when you apply. The other option is to add your resume and contact info in the conversation itself. If a job comes with screening questions, Claude walks you through them. You need to sign in to your ZipRecruiter account to apply in the chat, and jobs hosted on a company's website are finished on that company's site.